Cache-aware ITPM refers to tokens read from the cache not counting toward input-token limits, which holds for most models. It shapes how the **Request higher limits** form on Claude Platform on AWS is completed: the **Input** value under **Peak tokens per minute** leaves cache reads out. Both **Input** and **Output** are peaks for a single minute, not daily totals, and the numbers you enter apply to each model chosen in **Which models?**.